**I assumed every Zoom Cobrowse SDK setup needs `COBROWSE_BASE_URL` in the `.env` file alongside the credentials. Do I have to set it?**

No. The Cobrowse SDK environment variables reference in the Zoom plugin for Claude (`partner-built/zoom-plugin` in `anthropics/knowledge-work-plugins`) marks `COBROWSE_BASE_URL` as optional. It is an override: it replaces the SDK endpoint with one for a particular region or tenant. The only keys that the reference marks as required are `ZOOM_SDK_KEY` and `ZOOM_SDK_SECRET`.

If you do need the override, the value comes from a different place than the credentials. The key and secret are under App Credentials in the Zoom Marketplace, while the value for `COBROWSE_BASE_URL` comes from the Cobrowse SDK documentation or from your tenant provisioning details.